# Decision guide: which authentication setting fits which connection in Claude Desktop 3P

A third-party (3P) deployment of Claude Desktop makes several kinds of outbound connection. August 2026 releases added a setting for each of these cases.

**The bootstrap configuration fetch should use a service account.** Use the keys added in v1.32885.1 (2026-08-18), which replace `user:password@` in `bootstrapUrl`. Pick `bootstrapHeaders` for static headers sent on every fetch. Pick `bootstrapHeadersHelper`, the absolute path of an executable that prints headers as JSON, for a rotating token. With both set, helper output is merged over the static headers. Only device management or a local configuration file can supply these keys, and diagnostics mask the header values. In that release, either key was enough authentication for the fetch, without per-user sign-in, provided no `bootstrapOidc` provider was configured. A per-user sign-in bearer that was also present took precedence on `Authorization`.

**Telemetry exports should avoid static `otlpHeaders`.** Version 1.30096.1 (2026-08-13) offered two routes. Setting `otlpAuthMode` to `inference-credential` reuses the signed-in user's inference token. Pointing `otlpHeadersHelper` at an executable lets that program print the collector headers as JSON.

**A plugin marketplace sits on the inference gateway.** For a `url` marketplace in `allowedPluginMarketplaces` (beta), v1.32352.0 (2026-08-17) added the `credentialKind` value `inferenceCredential`, which fetches the marketplace with the credential the app already uses for inference.

**The identity provider audience-restricts access tokens.** Set the optional subfield `inferenceGatewayOidc.resource`, added in v1.30096.1. It sends an RFC 8707 resource indicator on gateway sign-in and on token refresh.